**Changing the wording your memory handler sends to Claude**

An application that needs its own phrasing for a file listing or a result message is free to use it. Whatever text comes back in the tool result is the text Claude reads, which is why the published behaviors and return strings count as recommendations. The firm requirement concerns coverage: each command Claude can request, such as `view` or `create`, needs handling in your client-side code. These rules apply to the memory tool (`memory_20250818`), the Claude API feature for files that persist across conversations.